An IT administrator, Hannah, receives the same screenshot from two engineers. Each had given Claude Code a hard task, waited a while with nothing arriving, and then saw this:

```
API Error: Stream idle timeout - no chunks received
```

One engineer works behind the company's Claude apps gateway and the other does not. That difference decides which guidance Hannah sends.

The Claude Code error reference points this message to two topics. In general it relates to the streaming idle watchdogs, and "Streaming idle watchdogs" is the topic to read. Behind a Claude apps gateway, the relevant topic is "Long thinking ends in proxy timeouts".

Hannah therefore asks first whether a Claude apps gateway is involved. The engineer behind the gateway gets the proxy timeout topic, and the other gets the watchdog topic.